`user.message` has limits on what it does to tool calls in a Claude Managed Agents session with async tools (beta, header `managed-agents-2026-04-01`). It is not a permission decision, so it neither allows nor denies a call. It also leaves calls and scripts open: sending one doesn't close a call or end a script. The exception to that second rule is a message sent after some kinds of stop.